**"This server's URL is missing or not a valid URL, so sign-in can't start." Claude Code, remote MCP server. Fix?**

There are two possible repairs, depending on how the entry is written. If the address is typed directly into the MCP server's entry, go to wherever that server is configured and set `url` to the server's real endpoint. If the entry uses a `${VAR}` reference, which names an environment variable, set that variable. After either change, run the sign-in again from your shell:

```bash
claude mcp login <name>
```

Claude Code prints this error because it refuses to start OAuth for a remote MCP server until the configured `url` parses as a URL.